A first-time Claude Code setup is one situation in which Claude should suggest installing plugins, which are collections of skills, commands, agents and hooks. So is a team wanting standardized workflows, a user needing multiple related capabilities, or a user wanting automations from Anthropic's official repository or another shared marketplace. These four conditions appear under "When to Recommend Plugins" in the plugins reference of the claude-automation-recommender skill.